An IT director at a logistics company hears the same request from several departments: people want Claude connected to the systems they use every day. He is willing, but only if administrators keep a say in what gets rolled out. So far he has handled it by answering emails one at a time.

Desktop extensions for Claude Desktop are built for this. They are installable packages that run Model Context Protocol (MCP) servers, which link Claude to tools and data, locally on each user's machine. With them an organization can deploy enterprise-grade MCP implementations with fine-grained admin controls. One such control belongs to organization owners: they can upload custom extensions to the organization and use the desktop extension allowlist to decide which extensions their users have access to.